# Decision guide: choosing how Claude Tag participates in a Slack channel

Every Slack channel where Claude Tag (Claude in Slack) is active has a setting named **How Claude participates**, which controls when Claude replies to that channel's messages. It has four options. Match the option to what the channel needs.

**People want Claude to wait until it is asked.** Choose **Only when @-mentioned**. Claude holds back until a person @-mentions it. This option has one exception: in a thread Claude is already part of, it can still reply with no mention.

**People are happy for Claude to use its judgment.** Keep **Respond automatically**, which is the default. Claude may reply to a channel message when it judges that the message warrants a reply.

**People want that judgment plus continuous reading.** Choose **Always awake**. Replies work as they do under **Respond automatically**, and Claude goes on reading the channel no matter how quiet or busy it becomes.

**New posts are usually tasks for Claude.** Choose **Start a thread session for every top-level message**. A working session is where Claude handles a request that needs investigation, tools, or a longer exchange. With this option, Claude opens one in a thread under a workspace member's new top-level message, tagged or not. Despite the option's name, some messages don't start a session.

**The goal is to switch Claude off.** None of the four options is that control. Turning Claude off in channels is separate from **How Claude participates**, and it is available to an Owner or a Claude Tag admin.